**I figured that even with Claude Enterprise, nothing in the plan could stop staff from opening their personal Claude accounts on the office network. Am I wrong about that?**

Yes, the plan does address this. Claude Enterprise includes network-level access control, which prevents access to personal or non-corporate Claude instances from enterprise networks. It is one of two network controls that Anthropic lists for the plan. The other is IP allowlisting. These network controls sit alongside the plan's identity and access, visibility and logging, data, and connector governance controls.